**Q: I changed an environment variable in my shell while Claude Code was already running, and the session is ignoring it. Shouldn't it pick up the new value?**

No. Claude Code reads shell environment variables at startup, so a later change takes effect only the next time you launch `claude`. Exit the session, set the variable in the shell you will launch from, and start again. On macOS, Linux or WSL:

```bash
export API_TIMEOUT_MS="1200000"
claude
```

Variables under the `env` key of a settings file are handled differently. Claude Code reapplies new and changed values to a running session when the file changes, except that a feature which reads its variables once at startup, such as OpenTelemetry monitoring, keeps its startup values until a relaunch.